**Proving that an MCP server rejects bad tokens**

An altered access token, or one meant for a different server, should never be honored by an MCP server that agents in a self-hosted Claude Managed Agents deployment call. To produce the altered case, swap two letters close to the end of a token that works. For the second case, present a valid token whose audience is another one. In the workload authorization grant setup, the required response to both is `401`.